Every Claude request for a customer you've marked as eligible for zero data retention (ZDR) should carry the ID of that customer's user profile. To see the mark itself, you have two opportunities. The update response includes it right away, and a later retrieval of the user profile shows it when you send the beta header used for the update, `platform-efs-attestation-2026-11-05`. The field to inspect is `policy_attestations`.